With two Microsoft Purview label GUIDs in hand, an endpoint administrator at an engineering firm needs to tell Claude Desktop to stay away from content that carries them. The local Microsoft 365 connector takes them in its own entry, and there are two ways to add them.

In the in-app configuration window or the Enterprise Admin Console, he goes to **Connectors** and opens the Microsoft 365 server. Under **Sensitivity labels**, he clicks **Add** per label, pastes the value into **Label GUID**, and confirms that **Effect** is `block`.

When writing the JSON, plist, or registry value by hand, he puts `sensitivityLabels` inside the Microsoft 365 entry in `managedMcpServers`:

```json
{
  "name": "Microsoft 365",
  "server": "microsoft365",
  "tenantId": "DIRECTORY_TENANT_ID",
  "clientId": "APPLICATION_CLIENT_ID",
  "sensitivityLabels": [
    { "labelId": "LABEL_GUID_1", "effect": "block" },
    { "labelId": "LABEL_GUID_2", "effect": "block" }
  ]
}
```